**We run Claude Code on Bedrock with a bearer token, and its policy doesn't include `bedrock:GetInferenceProfile`. Will our requests just fail?**

They will still succeed. Claude Code normally uses `bedrock:GetInferenceProfile` to resolve an application inference profile ARN to its foundation model and choose the right request shape. When the token lacks the permission, Claude Code recovers on its own by retrying once with the alternate shape. The cost is one extra round-trip for each new model.

Your setup is where this shows up most often: in `AWS_BEARER_TOKEN_BEDROCK` deployments, the token's policy is typically narrower than a full IAM role. Add `bedrock:GetInferenceProfile` to the token's policy and the retry goes away.